A learner who wants to know what being "fluent" with AI actually means, and why it is worth caring about, can watch a video on that subject in Claude Academy. The video belongs to the course "AI Fluency: Framework & Foundations" (`ai-fluency-framework-foundations`), where it appears in the lesson titled "Why do we need AI Fluency?".